Kwame leaves Claude Code running on his office machine and steers it through Remote Control while he is out inspecting installations. Questions get forwarded to him, but he often can't respond right away, and by the time he looks, the prompt has been canceled.

The Claude Code setting behind this is `dialogExpiry`. It sets how long Claude Code waits for Remote Control to answer a forwarded dialog before it cancels the dialog. The same wait applies when an SDK host, rather than Remote Control, is the one expected to answer. Kwame can adjust it to suit how long he is usually away.

The key can go only in user or managed settings. For Kwame that means `~/.claude/settings.json`, unless his organization deploys it through managed settings. A project's `.claude/settings.json` and the local `.claude/settings.local.json` are outside its scope.